Making a team's work last beyond any one person, any one vendor or any one copy is one of three aims stated in a plugin listing on the Claude marketplace. The other two are guarding the core and building on what only the team has. This approach belongs, according to its own listing, to the plugin by Lex from SigmaStudioz called What If the Steward Built This.